A developer at a local newsroom wants an assistant to prepare a briefing every morning. His team has already built an event inbox, the durable list that holds events such as webhooks and user messages until a worker starts a run from them. He asks whether the morning trigger has to be written to that list too.

On Claude Managed Agents it does not. William Hu's guide "Building always-on agents" (November 13, 2026) shows that a scheduled deployment starts a session directly, without going through the inbox. A session is the transcript of messages and tool calls that a run, one period of work, operates inside. Schedules are built in to Claude Managed Agents, while the inbox is a part the developer builds.

The guide describes a custom build differently: there, every run starts with an event from the inbox, including runs triggered by a timer.